When planning a new mug, poster or T-shirt design, or searching for a print on demand niche, an Etsy seller can ask Claude for keywords and tags suited to a design or theme. The results come with estimated searches and competition. Within the Print on Demand Listings for Etsy plugin, the skill that supplies them is named `find-pod-keywords`.